A request for several items makes a commerce agent fan out several searches in a single round, so the tool-call figure in an eval case has to reflect what a well-behaved agent actually needs. One call is left out of the count: the turn's `present_suggestions`. The figure goes in the `max_tool_calls` key of the case's `expected` object, as laid out by the commerce-evals skill in the GitHub repository anthropics/commerce-agents.